An operations associate at an advisory firm reads portfolio reviews from several advisors and wants to know whether each one will be laid out the same way. The portfolio-rebalance-review skill in Anthropic's Claude for Financial Advisors plugin fixes the layout in Step 6, its output step. Claude is told to read `templates/drift-analysis.md` before writing anything and to keep that template's section headings and line labels as written. Everything goes into a markdown file first. The file opens with the drift analysis, the comparison of a client's allocation against an investment policy statement (IPS) or model portfolio, in the template's structure. The Executive Summary sits at the very top, so it is the first thing the associate sees on opening a review.